Up to 30 minutes saved per run is the figure Anthropic's case study of the cybersecurity company Cyera gives for one executive's Slack workflow. Draft replies arrive ready to send with a click, informed by research across his calendar, Google Drive, Notion, past call recordings and Snowflake, after a check of which messages he has already answered. This Claude DM (direct message) triage belonged to Steve Klementowski, Cyera's VP of AI.